**Q: In Zoom's chatbot-nodejs-quickstart, the webhook signature gets checked before the handler even looks at the event type, correct?**

Correct. In the webhook handler pattern that the Zoom plugin's Team Chat samples reference shows for the quickstart, `verifyZoomWebhookSignature(req)` is the first call. Only afterward does the function read `event` and `payload` from `req.body` and switch on the event name:

```javascript
async function handleZoomWebhook(req, res) {
  verifyZoomWebhookSignature(req);
  
  const { event, payload } = req.body;
  
  switch (event) {
    case 'bot_notification':
      return handleBotNotification(payload, res);
    case 'interactive_message_actions':
      return handleButtonClick(payload, res);
    // ... more cases
  }
}
```

A `bot_notification` event goes to the bot-notification handler, and an `interactive_message_actions` event goes to the button-click handler. Both handlers receive the payload and the response object.